The `betas` argument of the `anthropic_beta_claude_tag_slack_workspaces` data source, part of the public beta Anthropic Terraform provider, is an optional list of strings. Its values are sent in the `anthropic-beta` request header. They are additions rather than replacements: the data source always sends `experimental-claude-tag-2026-10-21`, and any `betas` configured on the provider itself are sent too. Leaving the argument out therefore still sends the Claude Tag beta value.